A data analyst named Tomás sees `Context exceeds the 200k-token limit by 94k tokens — run /compact or /clear to continue.` when he runs `/context` in Claude Code. His habit is to wipe the session each time, which costs him the history of the notebook he was debugging.

He usually doesn't need to run either command. Auto-compact, which summarizes older exchanges automatically to free space, is on by default in Claude Code. While it is on, the right move after a `Context exceeds` warning is to send the next message as normal. Only if that message still fails with `Prompt is too long` does he need to act, by following the recovery steps for that error, such as running `/compact` himself or disabling unused MCP servers with `/mcp disable <name>`.